**The Claude GitHub App as pull request author**

The Claude GitHub App is the author of pull requests that Claude Tag opens, whether the request came from a Slack channel or from a one-to-one direct message (DM). A repository's history therefore shows one author in both cases. This is the exception to DM attribution, where other work goes under the user's name. Authorship doesn't widen access: a DM session can work only with repositories connected on that user's own account.